**Building an MCPB, step by step**

An MCPB (MCP Bundle) packages a local MCP server for Claude Desktop, and building one takes five steps:

1. Install the MCPB CLI.
2. Write a stdio MCP server with the MCP SDK (`@modelcontextprotocol/sdk`).
3. Generate the manifest with `mcpb init`.
4. Pack the bundle with `mcpb pack`.
5. Double-click the generated `.mcpb` file to install and test it in Claude Desktop.

```bash
npm install -g @anthropic-ai/mcpb
mcpb init
mcpb pack
```

Before distributing the bundle, review the testing and best-practices guidance in the MCPB README.